**Gusto leave, balance and rate calls in payroll-prep**

The payroll-prep skill in Anthropic's small-business plugin takes each Gusto input from its own tool. Leave comes from `list_time_off_requests` for the period with `status: approved`. Every approved day is paid as PTO (paid time off) or sick, never as worked, and a pending request is a flag, not a paid day. Balances come from `get_time_off_balances`. Rates and classifications come from `list_employees` with each person's compensations, and a timesheet is never used for rates.